**Adding a stand-in upstream to the tunnel compose file**

A tunnel needs an MCP server to route to, and a Python sample fills that gap during testing of MCP tunnels on Claude Platform (research preview). The script, `hello_server.py`, builds `MCPServer("hello-server")`, marks a `hello` function with `@mcp.tool()`, and serves `mcp.run(transport="streamable-http", host="0.0.0.0", port=9000, stateless_http=True)`. Appending this block under `services` in `docker-compose.yaml` runs it as `hello-mcp`:

```yaml
  hello-mcp:
    image: python:3.13-slim
    working_dir: /app
    volumes:
      - ./hello_server.py:/app/hello_server.py:ro
    command: sh -c "pip install --quiet mcp && python hello_server.py"
    restart: unless-stopped
```